In a hurry to demo a warehouse inventory bot, a developer considers typing his API key directly into the Terraform provider block so that the configuration simply runs. He plans to share the saved plan with a teammate for review.

A key or token should never be written in the Anthropic Terraform provider block. Anything written there also ends up in plan files, so the plan he shares would carry the secret.

On the Claude API, the provider gets a credential in other ways. At a terminal, `ant auth login` creates a profile and makes it active, and the provider finds it with no variable to set. In a pipeline, Workload Identity Federation uses the job's identity token through a profile selected by `ANTHROPIC_PROFILE`. To tie the configuration to one credential, he sets the block's `profile` argument to a profile name.